**Side by side: retrying a refused Claude request with and without a credit token**

After a Claude model refuses a request, your own code can resend it to another model. The retry either carries a fallback credit token, which redeems the refusal's credit and has to match the refused request, or carries none. The two paths follow different rules.

| Question | With a token | Without a token |
| --- | --- | --- |
| Which model? | A permitted fallback model of the requested model, as for a `fallbacks` list entry | Any model |
| Earlier `thinking` and `redacted_thinking` blocks | Send them unchanged, because removal fails the match | Keep or remove them, and keep them when the new model can read them |
| Per-message effort message, Claude Opus 4.8 | Leave it in | Leave it out |
| Per-message effort message, Claude Sonnet 5 | Drop the message and the token | Leave it out |

Neither Claude Opus 4.8 nor Claude Sonnet 5 has per-message effort, which is why those rows exist. If a token retry returns a 400 error for the effort message, resend without the message and without the token.

Two more rules bind the token path. Remove `fallbacks` from the request, and edit only what the credit's fields-that-must-match rules allow.

One token rule reaches back to the first request. Claude Opus 4.8 runs without thinking when the retry has no `thinking` field, and adding the field only at retry time fails the match. To keep thinking, send this on the first request as well:

```json
{"thinking": {"type": "adaptive"}}
```

The thinking-block row concerns only your own retries, since server-side and client-side fallback handle those blocks for you.